Site reliability engineer Omar already has Claude Code watching his release branch using a saved default instruction file. Now he also wants a deployment check every five minutes, and he has started adding a second numbered job with its own timing to that file.

That approach won't create a second task. The file, `loop.md`, defines a single default prompt for a bare `/loop` in Claude Code, not a list of separate scheduled tasks. To schedule additional prompts alongside it, he passes the prompt to `/loop` directly:

```text
/loop 5m check if the deployment finished and tell me what happened
```

Because a prompt is supplied on the command line, Claude Code ignores `loop.md` for that loop. The other route is to ask Claude directly in plain language to schedule the extra prompt in the same session.